A path shows up in Claude's tool use request, and the application has to turn it into something Claude can read. For a file, it reads the contents, cutting them to the configured length if `max_characters` was specified (an option of `text_editor_20250728` and later). For a directory, it lists what is inside. The output goes back as a `tool_result` content block in a new `user` message. These steps are how an application serves the `view` command of the Claude API text editor tool.